**Q: OpenShell `/wait` came back without an approval. Now what?**

That depends on what `GET /v1/proposals/{chunk_id}/wait` returned. NVIDIA's OpenShell Policy Advisor guide (v0.1.2) covers three cases.

On `status: "rejected"`, the agent reads `rejection_reason` (what the reviewer typed) and `validation_result` (the prover's verdict, which often explains a reject driven by automated checks). If either has content, it addresses that feedback in a revised proposal. If both are empty, it drafts something materially different or asks the user.

On `status: "pending"` with `timed_out: true`, it calls `/wait` again.

On any non-2xx response, it surfaces the problem to the user and does not retry the denied action without approval.